Enumeration protection in Workload Identity Federation (WIF) on Claude Platform merges three rule problems into one error. The token exchange returns the same `401 authentication_error` whether the `federation_rule_id` (the `fdrl_...` ID of the rule to evaluate) does not exist, refers to an archived rule, or names a rule that the JWT is not authorized for. To resolve it, open the Claude Console, confirm the rule ID, and make sure the rule has not been archived.